Per request, per workspace, per agent or per session: Claude Platform data residency lets the inference geography be chosen at each of these levels, depending on the product. Messages API callers choose on every request or fall back on a default set for the workspace. Claude Managed Agents users choose in the agent's model configuration and can substitute a different value at session creation. The setting behind all of these choices is `inference_geo`.